# The device-side keys behind a Claude Desktop bootstrap server

A bootstrap server is an HTTPS endpoint that an organization hosts to authenticate each Claude Desktop user and return that user's configuration as JSON. The app has to know where the server is and how to sign in before it can ask for anything, so a few keys live on the device itself. `bootstrapEnabled`, `bootstrapUrl`, `bootstrapOidc` and `bootstrapHeaders` are all labeled MDM only. An administrator sets them in an MDM (mobile device management) profile or in the local configuration file, and Claude Desktop disregards them if they appear in the server's response.

`bootstrapUrl` is a string, available since version 1.10628.0. It names the HTTPS endpoint that returns a per-user JSON config overlay. Whatever the response sets takes precedence over local settings, and those values become read-only in the app.

`bootstrapEnabled` is a boolean from the same version, with a default of `true`. While it is on, the app fetches the settings from the bootstrap config URL at launch and applies them. Setting it to `false` skips the fetch but leaves the URL saved.

`bootstrapOidc`, an object that also dates from 1.10628.0, describes the organization's OpenID Connect identity provider. With it set, the user signs in through a browser, and the app sends the resulting token to the bootstrap server as a Bearer token. With it unset, the bootstrap sign-in uses a device code on the bootstrap server's own origin. One case skips sign-in altogether: if `bootstrapOidc` is unset and `bootstrapHeaders` (since 1.32885.1) is set, the app accepts those headers as enough authentication for the fetch.